A developer at an online tutoring company kept hearing the same complaint: students clicked into their lesson and only then discovered that the microphone was dead or the connection was too weak. She wanted to catch those faults before anyone entered the call.

The Zoom plugin, a partner-built Claude plugin in Anthropic's knowledge-work-plugins GitHub repository, covers this in a use case titled "Probe SDK Preflight Readiness Gate." It recommends running Zoom's Probe SDK before the flows in which a user joins or starts a meeting. The purpose is to detect device, browser, and network issues early.

For the tutoring site, that means placing the Probe SDK check ahead of the join step. A student's hardware, browser, and connection get examined first, and problems surface before the lesson begins.